**Holding partial output after a dropped response**

Partial output from an unfinished job sometimes has to wait. With async tools on the Claude Messages API, this happens when the application dropped Claude's response, for example an empty one, and the last `user` message still contains the call's first `status: "running"` result. That block stays unchanged, because output doesn't belong in it. Two routes remain. The application can hold the output until the job ends and put it in the final result. If it needs Claude to see the output earlier, it can resend the request and follow Claude's response with a late result.